**`ConvertYUVToBitmap` in the Zoom Video SDK WinForms wrapper**

`ConvertYUVToBitmap` is the `ZoomSDKManager` method that turns Zoom Video SDK YUV buffers into a `Bitmap`. It creates the bitmap as `PixelFormat::Format24bppRgb`, locks it with `LockBits` in `ImageLockMode::WriteOnly`, writes pixels through the `Scan0` pointer, and calls `UnlockBits` before returning. According to the Zoom plugin's guide, this direct memory access is 100x faster than `SetPixel`. The lines below omit the pixel loop.

```cpp
Bitmap^ bitmap = gcnew Bitmap(width, height, PixelFormat::Format24bppRgb);

// Lock for direct memory access (100x faster than SetPixel)
BitmapData^ data = bitmap->LockBits(rect, ImageLockMode::WriteOnly, ...);
unsigned char* rgbPtr = (unsigned char*)data->Scan0.ToPointer();

bitmap->UnlockBits(data);
return bitmap;
```